Claude's connectors, found at Organization settings > Claude Tag > Claude's connectors, is where the Sentry connector is added to Claude Tag. Click Add, select Sentry, fill in the connect form, and click Connect to save. Be aware that the first credential added for a service from this tab is on in every workspace and channel as soon as it is saved, so settle any narrower reach before clicking Connect.